**Verifying a mutual-TLS MCP server after setup**

Confirming that a managed MCP server with a TLS client certificate works in Claude Desktop on 3P takes a look at **Plugins > Your plugins > Show all**, where the server should be connected. A passing result in the in-app configuration window isn't enough alone. That window's check can succeed for a server that refuses connections lacking a certificate, and it can also succeed for one that admits them. The check with this limit is the one labeled **Test this connection**.